An application that uploads a PDF for Claude, sets no expiry and never issues a delete call will leave that PDF in storage. Only two events end a file's stay: an explicit deletion, or reaching an expiry that was chosen at upload time through the optional `expires_in_seconds` parameter. Expiry is not a guaranteed-deletion control, however. This persistence rule belongs to the Claude Files API, whose files are referenced in Messages API requests by `file_id`.